You have a setup token from an Owner, and your Claude Enterprise MCP tunnel on Kubernetes uses the option in which the setup component creates the certificates. The token goes into the cluster as a Secret, and `values.yaml` holds no token. Clear any earlier copy, then paste the token when prompted:

```bash
kubectl -n mcp-tunnel delete secret tunnel-setup --ignore-not-found
(
  printf 'Setup token: '; read -rs TOKEN; echo
  [ -n "$TOKEN" ] && printf %s "$TOKEN" |
    kubectl -n mcp-tunnel create secret generic tunnel-setup \
      --from-file=setup-token=/dev/stdin
)
```

When `kubectl` answers `secret/tunnel-setup created`, the token is stored in the Secret `tunnel-setup` under the key `setup-token`. The commands assume the install name `mcp-tunnel`.